**Q: Am I right that leaving out my open orders could make an inventory plan buy too much? I'm using the inventory-planner skill.**

A: Yes. The inventory-planner skill in Anthropic's Small Business plugin uses units on order to avoid double-ordering. If the figure is missing, the skill tells Claude to ask for it, and it singles the field out as "worth chasing" because its absence causes real over-buying. Lead time, the wait between ordering and receiving goods, gets a lighter treatment. It shows whether there is still time to order, and when it is missing the skill asks once per vendor and remembers the answer. In the skill's worked example, lead times were missing for all 84 SKUs, and Ray gave two by vendor: Ferguson 3 days and Watsco 10 days.